Reading large files from your folders, using the GPU, or drawing on every core and all the memory of an Apple silicon Mac or Linux computer calls for connecting it to Claude Science with remote control. A sandbox takes the place of a virtual machine and helps keep the computer and data safe by restricting the files and sites that code can reach. For GPU work, Linux setup asks about an NVIDIA GPU and the answer should be yes, while on a Mac extra setup is required.